Lucía's inventory agent often requests four warehouse lookups in a single turn. Her loop runs them one after another, and each takes a few seconds.

She can copy the pattern from "Multi-agent teams under latency pressure and budgets", a Claude Cookbook notebook written in Python on the Messages API. All `tool_use` blocks from one agent turn run concurrently through `asyncio.gather`:

```python
results = await asyncio.gather(
    *(call_tool(hub, clock, name, b, dispatch) for b in calls)
)
results[-1]["content"] += hub.drain(name)
messages.append({"role": "user", "content": list(results)})
```

Each `call_tool` returns `{"type": "tool_result", "tool_use_id": block.id, "content": out}`, and the results go back together in one user message. The `hub` object holds each agent's inbox, and any messages from teammates waiting there are appended to the content of the last tool result. Only client-side `tool_use` blocks need a `tool_result`. The notebook's default model is `claude-fable-5-1`.